**Tax-season-organizer: choosing the delivery format**

The tax-season-organizer skill, part of Anthropic's small-business plugin in the GitHub repository anthropics/knowledge-work-plugins, prepares quarterly estimated tax figures and year-end 1099 packages for an owner's accountant. It tells Claude to deliver either one in the format the owner has stored. Claude finds that choice in the `Output preference` field of the `## Business context` block, following the shared style guide rule in `../../shared/artifact-style.md`. The instruction is explicit about one thing to avoid: "never default to a markdown file."